Approval for Anthropic's Cyber Verification Program (CVP) doesn't turn access on for most products. An admin has to assign the program first. On Enterprise plans, it is assigned to a custom role. In Claude Console (API), it is assigned to a workspace. Pro, Max, Ultra, and Team plans are the exception: nothing needs to be done, because CVP access turns on automatically, and on Team plans it applies to every user.